Ahmed maintains lab computers for a business school and has LibreOffice in place for a workshop on spreadsheet agents. He has blocked out an afternoon to work out how LibreOffice must be configured before the demo's formula refresh will run.

For the Excel demo agent in `excel-demo/agent` of the anthropics/claude-agent-sdk-demos repository (Claude Agent SDK demos), the script handles that step. The agent's xlsx skill, its set of spreadsheet files, includes `recalc.py`, which recalculates formulas through LibreOffice and automatically configures LibreOffice on its first run. LibreOffice itself is still part of the required setup. Ahmed can trigger the configuration by running the script once from the agent folder, with the Python virtual environment active:

```bash
source .venv/bin/activate
python .claude/skills/xlsx/recalc.py Budget_Tracker.csv 30
```